# Self-check quiz: Azure subscriptions and Legacy ZDR for Claude in Microsoft Foundry

Legacy zero data retention (Legacy ZDR) is one of the data handling arrangements that Anthropic offers. Decide whether each statement about it is true or false, then read the answer.

**1. A new Azure subscription that calls Claude through Microsoft Foundry starts with Legacy ZDR on.**
False. On Foundry, Legacy ZDR is off for a subscription unless Anthropic has enabled it there.

**2. Subscription A has Legacy ZDR, so subscription B at the same company has it too.**
False. ZDR on one Azure subscription doesn't carry over to another. ZDR on a Claude Console organization doesn't carry over to Foundry either.

**3. Anthropic receives nothing about the caller's Azure account on a Foundry call.**
False. Each call comes with Azure account identifiers that Microsoft supplies to Anthropic, including the tenant, the subscription, and the Foundry resource that received the call.

**4. Legacy ZDR can cover model calls from a server running self-hosted Claude Managed Agents.**
True, on one condition: Legacy ZDR must be enabled for the subscription that holds the Foundry resource. When it is, the server's model calls are covered just as other Foundry calls are.

**5. A self-hosted Claude Managed Agents server calls a Foundry resource in subscription B, and only subscription A has Legacy ZDR. Its model calls are covered.**
False. The subscription that counts is the one holding the Foundry resource. Here that is B, where Legacy ZDR stays off until Anthropic enables it.